**Q: Not sure my account is entitled to use CoCounsel Legal in Claude. Who do I contact?**

Write to cocounselsupport@tr.com, the CoCounsel Legal support email, where entitlement and access questions are directed. If the system fails or a user has questions about access, the `cocounsel-legal:deep-research` skill tells Claude to share that address, the provider's name (Thomson Reuters) and the subscription requirement: a CoCounsel Legal subscription with the MCP connector enabled for the user's account. Claude is also told to share Thomson Reuters' policy links:

- Privacy: https://www.thomsonreuters.com/en/privacy-statement.html
- Terms: https://www.thomsonreuters.com/en/terms-of-use.html
- Accessibility: https://www.thomsonreuters.com/en/policies/accessibility.html